**Threat model entry: self-approval by a script in a Claude Managed Agents session**

*System.* A TypeScript client built on the reference custom tool loop for Claude Managed Agents (`client.beta.sessions`). A custom tool call whose `evaluated_permission` is `ask` waits for a `user.tool_confirmation` event with a `result` of `"allow"` or `"deny"`.

*Behavior being relied on.* The loop treats the first processed confirmation for a call as final and does not look at its sender. This is useful: a second client can approve, an answer sent by an earlier run of the process still counts, and an allow ends a prompt that is still open.

*Threat.* A script that can authenticate can send that confirmation for its own call.

| Credential the script can use | Enough to self-approve? |
|---|---|
| API key | Yes |
| Claude API access token | Yes |
| Self-hosted worker's cloud credentials | Yes |

*Primary mitigation.* Keep all three out of the script's reach. Removing only one or two leaves the path open.

*Fallback mitigation.* When isolation isn't possible, a processed confirmation no longer justifies running an `ask` call. Record the user's answer first, send it second, and run the call only if your record allows it. In this sketch, `approvedByUser`, `saveAnswer` and `savedAnswerAllows` are functions you write:

```typescript
const approved = await approvedByUser(call.name, call.input, signal);
await saveAnswer(call.id, approved);
await client.beta.sessions.events.send(session.id, {
  events: [
    {
      type: "user.tool_confirmation",
      tool_use_id: call.id,
      result: approved ? "allow" : "deny"
    }
  ]
});

// Before running any ask call:
if (!(await savedAnswerAllows(call.id))) return;
```

With that check in place, an allow sent by a script has no matching record, and the client does not run the tool.